**Claude Desktop signs in through our gateway. Is `"gateway"` enough in `allowedProviders`?**

*We set `allowedProviders` to just the gateway. Will Cowork and the Code tab pass for everyone signed in through our Claude apps gateway?*

That depends on each user's gateway policy. If it delivers settings under the `code` key, their Cowork and Code tab sessions already count as `"gateway"`. For everyone else, add `"customEndpoint"` to the list and pin the gateway's URL as `ANTHROPIC_BASE_URL` in the `env` block of Claude Code's `managed-settings.json`:

```json
{
  "forceLoginMethod": "gateway",
  "forceLoginGatewayUrl": "https://claude-gateway.internal.example.com",
  "parentSettingsBehavior": "merge",
  "allowedProviders": ["gateway", "customEndpoint"],
  "env": {
    "ANTHROPIC_BASE_URL": "https://claude-gateway.internal.example.com"
  }
}
```

Leave `allowedProviders` off the gateway host, where `claude gateway` won't run with it.